How much conversation text will arrive per step, and will the proxy in front of the monitoring tool accept it? The developer of a screenplay-feedback app asks this before sending whole scripts through Claude.

In Claude API OpenTelemetry tracing, the Full content mode adds prompts and responses to spans, each of which is one step in a trace. By default a span carries at most 0.75 MB of that content. The figure serves two purposes. It is large enough for a 200k-token context window of English text, and it sits under the 1 MB request limit that many observability platforms and proxies enforce.

If his tool is one of the partner platforms, he can pick it as the **Provider** in the Claude Console. The Console then applies a limit which that platform accepts, so he doesn't have to work one out.